# Prompt review: a coding agent moving to Claude Fable 5.2

The prompt under review:

```text
You are a coding agent. Implement the requested change.
Feel free to hand work to subagents whenever it helps.
```

The harness runs long, multistep tasks at `medium` effort (effort is the parameter that sets thinking depth) and shows users only the text the model writes.

**Comment 1: nobody owns the code.** The prompt never says whose repository this is. Anthropic tested Claude Fable 5.2 on small coding tasks, and when ownership went unmentioned the model tended to build onto the existing structure. It also tended to report problems it noticed nearby and leave them unfixed. State who owns the code.

**Comment 2: the second line invites delegation.** A subagent is a helper agent that takes on part of the work. The amount Claude Fable 5.2 delegates varies with the harness and the tasks, and in an agentic coding product whose prompts encourage it, the model delegates readily. Subagents can make up a large share of a session's cost, so set expectations for their use.

**Comment 3: the end of a turn may not be the end of the task.** Claude Fable 5.2 sometimes finishes a turn by listing what is left, offering to go on, or stopping at an ordinary obstacle. `low` and `medium` effort see this more often, and this harness uses `medium`. Include the API default, `high`, in the evals.

**Comment 4: users may see little output.** Claude Fable 5.2 can chain many tool calls with scant user-facing text, and it might start the first call unannounced. An interface that displays only model text needs to account for those quiet stretches.